**Q: My scripts manage MCP tunnels through the Admin API at `/v1/organizations/tunnels`. That's still the right place for this, isn't it?**

Those endpoints have been superseded. The Claude API's Tunnels API at `/v1/tunnels` replaces the Admin API endpoints at `/v1/organizations/tunnels`. The older path remains available during a migration window, which is why your scripts may still run, but that window is the period for moving them over.

To create a tunnel on the newer path, call `POST /v1/tunnels` with the header `anthropic-beta: mcp-tunnels-2026-06-22`, which the Tunnels API requires. Note that the replacement is in research preview and may change without a deprecation period.